`MessageCreateParams` is the request object for Claude's Messages API in both the Anthropic Java SDK and the Anthropic Rust SDK. In each, a builder is configured, closed with `.build()`, and the result is given to `client.messages().create(params)`, where `messages()` is a method call. The PHP and Ruby quickstarts skip the builder and write the arguments directly in the `create` call.

```java
var params = MessageCreateParams.builder()
    .model(Model.CLAUDE_OPUS_5_6)
    .maxTokens(1000)
    .addUserMessage("What is a haiku?")
    .build();
Message message = client.messages().create(params);
```

```ruby
message = client.messages.create(
  model: Anthropic::Model::CLAUDE_OPUS_5_6,
  max_tokens: 1000,
  messages: [{role: "user", content: "What is a haiku?"}]
)
```